A sales leader heading into a 1:1 with a rep may want that rep's pipeline, recent activity and the places where the rep may need help. Anthropic's sales plugin, in the knowledge-work-plugins repository, gathers this with the `rep-context` skill. For the whole team at once, broken out by rep and stage with at-risk deals and coaching moments, the leader uses `team-pipeline`.